Oyelaran, a platform engineer at a logistics firm, has written a few custom commands, one helper agent and an event handler for Claude Code. He wants to bundle them into one shareable plugin and asks which folder holds what, and whether every folder must exist.

The plugins README in anthropics/claude-code lists five optional components at the plugin root:

```
plugin-name/
├── commands/                # Slash commands (optional)
├── agents/                  # Specialized agents (optional)
├── skills/                  # Agent Skills (optional)
├── hooks/                   # Event handlers (optional)
└── .mcp.json                # External tool configuration (optional)
```

Since all five are optional, Oyelaran creates `commands/`, `agents/` and `hooks/` for what he has, and skips `skills/` and `.mcp.json` because his plugin includes no Agent Skills or external tool configuration.